**Q: A new AI rule just came out and my GC wants to know what it changes for us. Does the claude-for-legal AI governance plugin have anything for comparing a regulation with where we stand today?**

It does. The ai-governance-legal plugin in the anthropics/claude-for-legal repository includes a regulation gap analysis command:

```
/ai-governance-legal:reg-gap-analysis
```

The command diffs a new AI regulation against your team's posture, meaning it compares the rule with your current governance position. You see what gaps the rule opens and what remediation it forces. The plugin's README frames all such output as a draft for attorney review, with citations tagged by source so you know which ones came from a research tool and which need checking.